The `aoc` table in the anthropics/healthcare fraud-detection skill lists pairs that link an add-on code to its primary code, and it feeds detector D3, one of the skill's deterministic claim checks. CMS publishes the data quarterly as a zip whose name ends in a date. Because the file inside is in fixed-width format, it needs preprocessing. The URL pattern is:

```
cms.gov/files/zip/add-code-edits-medicare-effective-MMDDYYYY.zip
```